An aquarium-care agent on Claude Managed Agents runs shell commands and also calls the developer's own `read_sensor` function. In the traces, the shell commands are visible, but the sensor function is nowhere to be found.

OpenTelemetry tracing names tool spans by who runs the tool. A tool that the Claude API runs appears inside the turn span as `anthropic.tool_use <name>`, for example `anthropic.tool_use bash` with `gen_ai.tool.name = bash`. A custom tool is run in the application by the Anthropic SDK's session tool runner. Its span is `anthropic.custom_tool_use <name>`, and it comes after the turn rather than inside it.

The SDK emits that second kind, so it exists only when SDK tracing is set up. Once the developer sets up SDK tracing alongside API tracing, `anthropic.custom_tool_use read_sensor` shows up following the turn that asked for it.